**Worked example: archiving last quarter's drafts in an agent's memory store**

A team runs a report-writing agent on Claude Managed Agents. The agent keeps working notes in a memory store, a workspace-scoped collection of small text documents (memories) that persists across sessions. At quarter end, the team wants everything in `/drafts/` moved under `/archive/`. No agent session is needed, because the host-side memory API, `client.beta.memory_stores.memories.*` in the Python SDK, lets application code manage memories directly. It exists for review workflows, for correcting bad memories and for seeding stores out-of-band. Memory stores are in public beta under the `agent-memory-2026-07-22` header, which the SDK sets automatically.

*Step 1: select the memories.* The store also holds `/drafts_old/q4.md`, which must stay where it is. The `path_prefix` argument scopes a listing and should end in a slash, so `"/drafts/"` covers `/drafts/summary.md` and leaves out `/drafts_old/q4.md`. The `depth` parameter is available as well, to bound how far the tree walk goes.

*Step 2: move each one.* A move is a rename, done with `memories.update` and a new `path`. The call identifies the memory by its `mem_...` ID, never by its current path, and it can change `content`, `path` or both.

```python
entries = list(
    client.beta.memory_stores.memories.list(store.id, path_prefix="/drafts/")
)
for m in entries:
    if m.type != "memory":
        continue  # skip directory-like entries
    client.beta.memory_stores.memories.update(
        m.id,
        memory_store_id=store.id,
        path="/archive/2026_q1" + m.path,
    )
```

*Step 3: expect collisions.* If another memory already sits at `/archive/2026_q1/drafts/summary.md`, that rename fails with `409` and `memory_path_conflict_error`, the same error that `memories.create` returns for an occupied path. The script then needs a different destination for that memory.

The `/archive/` folder here is only a path convention. Archiving the store itself is a separate operation that can't be undone, and after it the store's memories can't be created or updated.